**Writing and auditing skills during a fold**

In Anthropic's single-agent-loop-kit, a "fold" converts a subagent into a skill plus tools inside the main agent, one subagent at a time. Writing skills and auditing them is work that the kit's `single-agent-loop` skill passes to a plugin where the plugin does it better than the skill's own step files. Running the line below adds that plugin:

```
/plugin install skill-creator@claude-plugins-official
```

The command for this work is `/skill-creator`.